**Recovering from a Claude API ramp limit error**

A ramp limit error on the Claude API is a 429 `rate_limit_error` that can be returned after a sharp jump in traffic, because ramp limits cap how fast an organization's token usage on a model can grow. Anthropic advises three steps in order. First, wait the number of seconds given in `retry-after`. Next, keep traffic steady at the level where requests succeed. Finally, raise traffic gradually.